A developer who wants one reaction to a reached monthly spend cap, another to ordinary rate limiting and a third to a network timeout can get that separation from the Claude API SDKs. The spend cap is matched by its error code, rate limiting by its HTTP status, and the timeout as a connection failure, since no response came back. A final branch takes whatever error response remains. Install the latest SDK version before writing handlers in this style, because they depend on it.